**What forces a Claude Code runner to exit mid-drain**

A Claude Code self-hosted runner can quit at once, abandoning the unfinished steps of its graceful shutdown, known as the drain. The cause of such a forced exit is a `SIGTERM` that arrives after draining has begun. On a runner without `--defer-shutdown-max-min`, counting is simple: the first `SIGTERM` begins the drain and the second `SIGTERM` ends the runner. Runners serve self-hosted environments, where Claude Code cloud sessions run on your own infrastructure, a public beta open to Team and Enterprise plans.